Listings on an antiques auction site get their descriptions from Claude. The Python developer has registered an OpenTelemetry tracer provider (the object that creates spans, or trace records, and passes them to an exporter) that prints to his terminal. He wants to know what success looks like and how to move the records into the company's monitoring tool.

With the console exporter in place, one Anthropic SDK call produces one span, named `anthropic.messages.create`:

```python
message = client.messages.create(
    model="claude-opus-5-6",
    max_tokens=1024,
    messages=[{"role": "user", "content": "Describe a brass ship's bell"}],
)
```

Console printing is meant for this early look, before an observability platform is connected. To deliver the spans to the monitoring tool, he replaces the console exporter with an OTLP exporter pointed at that platform. The call itself stays unchanged, since the application's exporter does the sending.